Whether an agent runs on a version 4 model, a version 5 model or a preview model, its session can be streamed if the model ID is one of the following twenty. Version 4 IDs are `claude-opus-4-8`, `claude-opus-4-7`, `claude-opus-4-6`, `claude-opus-4-5-20251101`, `claude-sonnet-4-6` and `claude-haiku-4-5-20251001`. Version 5 IDs are `claude-fable-5-2`, `claude-fable-5-1`, `claude-fable-5`, `claude-mythos-5-2`, `claude-mythos-5-1`, `claude-mythos-5`, `claude-opus-5-6`, `claude-opus-5-5`, `claude-opus-5`, `claude-sonnet-5-6`, `claude-sonnet-5-5`, `claude-sonnet-5` and `claude-haiku-5-5`. The remaining ID is `claude-mythos-preview`. Together they are the supported models of the session event stream in Claude Managed Agents (beta).